After closing the books with Claude, a dental lab owner wants to stop or take one sensible next step. Earlier in the session he turned down a suggestion to chase overdue invoices, and he does not want to hear it again.

Anthropic's Small Business plugin limits what happens at this point. Its close-month skill tells Claude to state in one line that the month is closed, the forecast is refreshed and the packet is published. Claude then offers the single most relevant next step, with at most two others nearby. The skill's wording is: "Max three offers. Never repeat an offer the owner declined this session." For the lab owner, that means a one-line confirmation and a short list of no more than three offers, with invoice chasing left off because he already declined it in that session.